**List Plugin Versions (Claude API, organization endpoints)**

List Plugin Versions is the Claude API organization endpoint that returns the versions of a single Plugin. It uses the GET method, and `{plugin_id}` in the path stands for the Plugin whose versions are wanted:

```
GET /v1/organizations/plugins/{plugin_id}/versions
```

Results are ordered newest first, so the most recent version leads the list and older versions follow it. A POST to this same path is a separate operation, Create Plugin Version, which adds a version.